Client and market insights, deck creation, financial analysis, and transaction management are four areas of banking work that one Claude marketplace plugin groups together. The listing calls its contents "Investment banking productivity tools" and names those four areas as their scope. That plugin is called Investment Banking, and its page is found at claude.com/marketplace/plugins/investment-banking.